**I've been building software for years. With the feature-dev plugin I figure I can skip a few phases and ignore what the agents report, as long as the final code works. Any reason not to?**

The plugin's README advises against both shortcuts. In its tips, the Feature Development Plugin (feature-dev) from Anthropic's `claude-plugins-official` repository says "Don't skip phases", because each phase of the `/feature-dev` workflow serves a purpose and builds on the previous one. It also tells users to review agent outputs, since the agents provide valuable insights about the codebase.

If your aim is less back-and-forth, another tip covers that: be specific in the feature request. The README puts it as "More detail = fewer clarifying questions".